A hotel group's developer has defined dozens of tools for an assistant built on the Claude Messages API. Some, such as one that books the ballroom, are rarely needed, and he would prefer that they stay out of the initial system prompt.

The optional boolean `defer_loading` handles this. When it is true, the tool is not included in the initial system prompt. It is loaded only when it is returned via `tool_reference` from tool search. That condition matters for his design: a deferred tool depends on tool search returning it, and the Messages API lists `ToolSearchToolBM25_20251119` and `ToolSearchToolRegex20251119` as tool search types. He marks the ballroom tool this way:

```json
{
  "name": "book_ballroom",
  "input_schema": {
    "type": "object",
    "properties": {"date": {"type": "string"}}
  },
  "defer_loading": true
}
```